`client.Beta.Agents`, `client.Beta.Sessions` and `client.Beta.Environments` are entry points to Managed Agents in the Anthropic C# SDK, the official Anthropic SDK for C#. Managed Agents is a beta feature, and all three paths sit under `client.Beta` on the client. The list is not exhaustive: related namespaces are also part of the SDK's support for the feature.